**Checking for QuickBooks Payroll before assuming there is none**

Businesses on QuickBooks often have QuickBooks Payroll without having Gusto, so the absence of Gusto does not prove that payroll data is unavailable. Claude is therefore directed to check for QuickBooks Payroll first. If no payroll connector turns up at all, the work continues and ends in a validated run sheet for manual entry, which is an intended outcome. This guidance comes from plan-payroll, the payroll-planning skill in Anthropic's Small Business plugin.